YMCA South Australia is a nonprofit social enterprise and a Claude customer featured in a case study on claude.com. It delivers programs in recreation, aquatics, gymnastics, children's services and allied health across more than 65 locations in South Australia. The organization employs around 1,250 staff. Its annual revenue exceeds $50 million and comes predominantly through government contracts.